**Does listing memory versions on Bedrock return a plain array? My parser expects one.**

No, it returns an object. A successful (200) response from List Memory Versions, the beta Claude API endpoint on Amazon Bedrock, has two top-level fields. `data` is the array of memory version objects on the current page, newest first. `next_page` is an opaque pagination cursor whose value starts with `page_`, and it is `null` when no more results remain.

Point your parser at `data` for the versions. To read further, send the `next_page` value back in the `page` query parameter of the next request, and stop once `next_page` comes back `null`. Because the cursor is opaque, pass it along unchanged.